**Briefing: access and governance in Sisense MCP**

**What it is.** Sisense MCP, listed in the Claude marketplace, connects Claude to a company's Sisense analytics. Users ask about governed company data in everyday language, without a query language or a hunt through dashboards, and get answers grounded in the models kept by their data team.

**Who can connect.** Two conditions apply. The user must hold a Sisense account on an instance that has Sisense Intelligence (Cloud-Linked Features) turned on, and the user must have access to the data in question.

**Whose permissions apply.** Each request runs as the signed-in Sisense user. The permissions and data security already in place in Sisense carry over unchanged.

**What it leaves untouched.** The connector never creates, edits or deletes dashboards, widgets, models or data in Sisense. Users can still open an existing dashboard or assemble one from charts made in the chat, and they can filter it or add an AI summary. Such dashboards are drafts in the chat, and none of them is saved to Sisense.

**One effect to know about.** Users can check their Sisense Pulses through the connector to see which ones fired, why they fired and what data lies behind them. Running a Pulse on demand has a consequence: if the Pulse fires, its notifications are sent.